**Checking a claim before it goes on air**

Lucía produces a local radio programme. A guest has claimed that bicycle commuting in her city doubled, and she wants it verified with actual wording and numbers from published material, not a paraphrase from memory. She wonders whether a tool named for reports covers a job this narrow.

The Research Report Writer plugin for Claude has a component called research-report, and a fact check is one of the uses it names. Its description says it answers "a research question with figures and quotes taken from the text of the sources", and says to use it whenever someone asks for a report, briefing, literature review, comparison or fact check.

Lucía can therefore phrase the guest's claim as a research question and ask for a fact check. The same component is described as covering a pre-interview briefing or a comparison between two cities.